**Cutting down approval prompts for a private catalog**

Hannah runs a catalog of twelve Claude Code plugins, with the catalog file and the zip files on one HTTPS host. Each listing names the same token script, and her teammates are tired of approving it for every install and update.

A `headersHelper` (v2.1.238 or later) is a command whose JSON output Claude Code sends as HTTP headers. It can be set on the marketplace's `url` source instead of on each plugin entry. That version is declared in a settings file, such as an `extraKnownMarketplaces` entry, and not in the published catalog. Claude Code therefore doesn't ask the user to accept it on each install or update; the declaring settings file decides when it runs. In user settings it runs without asking, while in project settings it waits for folder trust.

Its headers reach archive downloads on the marketplace URL's origin: the same scheme, host, and port.